A cleanup script for a Claude Platform organization's Workload Identity Federation setup might first print the registered identity providers and then archive a service account, reading `archived_at` from the returned object. In the Python SDK, with an `org:admin` OAuth token, both resource types offer `list(limit=20)`, iterable in a `for` loop, and `archive`, which takes a `svac_...` or `fdis_...` ID. The methods live on `client.organization.federation.issuers` and `client.organization.service_accounts`.

```python
import anthropic

client = anthropic.Anthropic()
for issuer in client.organization.federation.issuers.list(limit=20):
    print(f"{issuer.id}: {issuer.name}")

service_account = client.organization.service_accounts.archive(
    "svac_01ABCDEFabcdef0123456789XY"
)
print(f"archived_at: {service_account.archived_at}")
```